A plan, a correction or a stop signal is what comes back when Henji, the agent that drafts customer email replies for Anthropic business development representative Shahboz Ibragimov, asks for help. Opus produces that response after reading Henji's work up to that point. Henji itself runs on Sonnet and completes the draft afterward, leaving it for Ibragimov to review. The pattern is the advisor strategy in Claude Managed Agents, described in his October 16, 2026 post.